Kwame, an associate general counsel, has a tidy answer on screen from the Legal plugin's `/brief` skill in Claude Cowork. An engineering manager is waiting, and pasting the conclusion straight into a reply is tempting.

He should verify it first, because he is the one signing the reply. The check has four steps:

1. Find what the question reopens. The brief lists the parts of his prior review that it affects.
2. Click the citation on the claim he is relying on. Every claim links back to its source section.
3. Read the line in the source and confirm that the brief quoted it correctly.
4. Make the call, now that he has read the source himself.

The check concentrates on the finding Kwame will act on, and it happens before he sends anything.